**`ResultError` and `ProcessError` clause order**

`ResultError` is a subclass of `ProcessError` in the Python Claude Agent SDK, which means a single `except ProcessError` clause catches both. `ResultError` marks exits where the Claude Code CLI reported an error result, and it has been raised for them since `claude-agent-sdk` 0.2.140. To give each exception its own handling, list `except ResultError` first:

```python
try:
    await run_agent()  # your code that uses the SDK
except ResultError as error:
    print(error.data)
except ProcessError as error:
    print(error.exit_code)
```